Unified Claude removes a choice from the start of a task. In a Claude Enterprise organization that has it turned on, members don't pick chat or Cowork before they begin. Anthropic describes Unified Claude as one experience for both, in which every conversation starts out as a chat. The behavior is conditional on the feature being on for the organization.